**I'm new to this and just put the Zoom Team Chat demo behind a reverse proxy. Which page addresses should I be testing, and is there anything the proxy itself has to pass along?**

Two items in the quick production checklist of the Zoom plugin's team-chat skill cover this. The plugin is partner-built and lives in Anthropic's knowledge-work-plugins repository. For the user interface, the checklist says to confirm that the current routes are `/team-chat/user-demo` and `/team-chat/bot-demo`. For the reverse proxy, the server that receives requests and relays them to your application, it says to confirm that `/team-chat/api/*` is forwarded correctly.

```
UI routes:        /team-chat/user-demo
                  /team-chat/bot-demo
Proxy forwards:   /team-chat/api/*
```

The checklist lists these as separate confirmations, so verify the two pages and the API forwarding individually.